Cleaning up old individual caps in a Claude Enterprise organization can have a side effect: some members may end up free to spend without any limit. This happens when their group, their seat tier and the organization all lack a default for them to fall back on. Where a default does exist at one of those levels, the member simply inherits it. The Spend Limits API call that triggers this fallback is `DELETE /v1/organizations/spend_limits/{spend_limit_id}`, which removes the member's per-user override. Defaults are configured in claude.ai Organization settings.